Going over a limit doesn't always produce the same error in Claude Managed Agents (beta) dynamic workflows. A run that outlasts its lifetime ends with `timeout_error`, and one that exceeds its thread limit ends with `thread_limit_error`. Exceeding one of the server's further limits on a workflow gives `unknown_error`, the value also used when the server can't continue the run or the session terminates on an unrecoverable error. When the workflow itself fails, the value is `program_error`. All four arrive in `result.error.type` on `workflow_run.status_ended`. New ones can appear, still under `result.type: "error"`, so map unfamiliar values to a generic failure.